**My `Calculator` class subclasses `Anthropic::BaseTool` and is ready. What actually runs it when Claude asks, and do I pass the class or an object?**

Pass an object. The Anthropic Ruby SDK has a tool runner, a helper that handles the tool execution loop automatically, and its `tools` array takes instances of `Anthropic::BaseTool` subclasses. You reach it through the `beta` namespace:

```ruby
anthropic = Anthropic::Client.new

anthropic.beta.messages.tool_runner(
  model: Anthropic::Model::CLAUDE_OPUS_5_6,
  max_tokens: 1024,
  messages: [{role: "user", content: "What's 84 / 12?"}],
  tools: [Calculator.new]
).each_message { |message| puts message.content }
```

Notice `Calculator.new` in the array. The `each_message` block receives each message, and here it prints the content. This example uses Claude Opus 5.6 on the Claude API.